When updating and reloading the window haven't brought back the chat panel of the Claude Code extension for VS Code, the remaining route is a report on the public issue tracker at github.com/anthropics/claude-code/issues. Collect the log before filing it. You get the log by opening the Command Palette, running **Claude Code: Show Logs**, and copying what appears. Strip out any private content from the copied text before you post it.